During code review at a veterinary clinic's software vendor, someone questions a shell script that drafts vaccination reminders with `claude-opus-5-6`. The script posts a JSON body to the Claude API over cURL, yet nothing in it declares what format that body is in. The author assumed the curly braces made it obvious.

The reviewer is right to flag it. On raw HTTP requests to the Claude API, `Content-Type` is a required header, and the value to send is `application/json`. It goes alongside the API key in `x-api-key` and the required `anthropic-version` header. The corrected script reads:

```bash
curl https://api.anthropic.com/v1/messages \
  -H "Content-Type: application/json" \
  -H "x-api-key: $ANTHROPIC_API_KEY" \
  -H "anthropic-version: 2026-10-21" \
  -d '{
    "model": "claude-opus-5-6",
    "max_tokens": 16000,
    "messages": [{"role": "user", "content": "Draft a friendly vaccination reminder for a dog named Biscuit."}]
  }'
```